Complex, multistep research can draw on outside information and on a person's own work material. Microsoft 365 Copilot has an agent that reasons over both: the web and trusted third-party data on one side, and the user's emails, chats, meetings, files and other work content on the other. Microsoft calls this reasoning agent Researcher.